Within an hour is how long most searches for high-value jobs take in Claude Code, and the search runs as a cloud session in auto mode. That session starts after you confirm a dialog, which also states whether your repository gets uploaded for the run. This sequence of dialog, confirmation and cloud session is what follows when you enter `/big-bets`. The command is limited to some plans as a public beta, it requires access to auto mode, and the HIPAA configuration makes it unavailable.